# Worked example: a client tool round trip in the Claude API

A finance app wants Claude to answer "What's the S&P 500 at today?" with data from the app's own price function. That calls for a client tool, meaning a tool that the developer runs. The Claude API's other type, server tools (the web search tool is one), follows per-tool behavior that this example does not cover.

The app lists the tool in the `tools` array:

```json
{
  "name": "get_stock_price",
  "description": "Get the current stock price for a given ticker symbol.",
  "input_schema": {
    "type": "object",
    "properties": {"ticker": {"type": "string"}},
    "required": ["ticker"]
  }
}
```

The `description` can be omitted, though including one is strongly recommended. The `input_schema` is a JSON schema that describes the `input` the model will write.

The model may then respond with a `tool_use` content block:

```json
{"type": "tool_use", "id": "toolu_01D7FLrfh4GYq7yT1ULFeyMV", "name": "get_stock_price", "input": {"ticker": "^GSPC"}}
```

The app runs its function with `{"ticker": "^GSPC"}`. Returning the result is optional. To do so, the app sends a `tool_result` block in a later `user` message, with `tool_use_id` matching the block's `id`:

```json
{"type": "tool_result", "tool_use_id": "toolu_01D7FLrfh4GYq7yT1ULFeyMV", "content": "259.75 USD"}
```

The optional `tool_choice` parameter governs how the model uses the tools it is given. It can be directed to one specific tool, to any available tool, or to no tools at all, or it can be left to decide by itself. Both `tools` and `tool_choice` are accepted by `POST /v1/messages/count_tokens`, so the app can count tokens first.

Running client-side functions is one use of tools. They also suit any case where a developer wants output in a particular JSON structure.